**Allow once** is the option to select when Claude asks for approval of a change through the Microsoft 365 connector, such as sending mail or updating a file. Read the request first, then select **Allow once** to approve that single change. The approval doesn't carry forward, so Claude asks again next time.